**Web search in the Claude apps: questions about recent information**

Web search lets Claude look up current data on the live internet, using supported models such as Opus 5.5, Sonnet 5.5 and Haiku 5.5. A question about recent information sets it in motion. Asking "Are there any upcoming meteor showers?" or "What are the latest developments in quantum computing?" leads Claude to search the web. On Team and Enterprise plans, an Owner or Primary Owner must first enable the feature for the workspace in Organization settings > Capabilities.